**Held by the customer, counted as the platform's**

Whose bucket is it when the end customer holds it but the platform set it on their user profile? For the limit of one organization's EFS buckets per Google Cloud project, the answer is the platform's. For Safety Cases, which flag possible misuse found by automated review, the customer-held bucket is the destination for that customer's cases. Both points describe how Enterprise Frontier Safeguards (EFS), in beta on Claude Models on Google Cloud (Google managed), treats a bucket set on an end customer's user profile.